**Q: We install Claude Code on our remote SSH servers by hand. Is there anything to do before letting laptops update to Claude Desktop v20.24353.0, or can the servers catch up later?**

Update the servers first. Claude Desktop v20.24353.0, released on 2027-01-05, changed the Claude Code version that SSH hosts need to 2.1.359. Administrators who install Claude Code on their SSH hosts themselves had to add 2.1.359 before the computers running Claude Desktop updated.

Catching up later leaves a gap: until 2.1.359 is on a host, Code sessions on that host might not start. If some laptops have already updated and their SSH sessions are failing to start, add Claude Code 2.1.359 to the hosts they connect to.